# Timeline: one session, followed from creation to a closed stream, on self-hosted Claude Managed Agents

This walkthrough follows a session on a self-hosted Claude Managed Agents server whose settings are all at their defaults.

**The session is created.** `scheduler.sandbox_claim` (`CMA_SCHEDULER__SANDBOX_CLAIM`) is `immediate`, so a worker may start the session's sandbox right away. That gives the first tool call the shortest wait. Had the value been `tool_call`, the sandbox could start only at the first tool call that needs it, and a session without such a call would use none.

**A model response stalls.** The response to a model call delivers nothing for five minutes. The server gives up that attempt, because `limits.stream_idle_timeout` (`CMA_LIMITS__STREAM_IDLE_TIMEOUT`) is `5m`. A longer clock also covers the call: `limits.model_call_timeout` (`CMA_LIMITS__MODEL_CALL_TIMEOUT`) is `20m`, includes retries, and cancels the call when it runs out. In this session, a retry finishes within that time.

**The agent calls an MCP tool.** The call finishes in three minutes. It had one minute to spare, since the server gives up an MCP tool call that runs past `limits.mcp_call_timeout` (`CMA_LIMITS__MCP_CALL_TIMEOUT`), which is `4m`.

**The session goes quiet.** A client still has an event stream open, but no more events arrive. After ten minutes without one, the server closes the stream under `limits.event_stream_idle_timeout` (`CMA_LIMITS__EVENT_STREAM_IDLE_TIMEOUT`), whose default is `10m`. An operator can choose another duration, as long as it's greater than zero.